`memory_store` is the object type of a memory store in the Claude Managed Agents beta on Amazon Bedrock. It is a named container for agent memories. A store is attached to a session through the session's `resources[]`. In API responses on Amazon Bedrock, a store is represented as a `BetaManagedAgentsBedrockMemoryStore` object, whose `type` field holds the value `"memory_store"` and whose ID has the form `memstore_...`.